The founder of a subscription business has no accounting background, yet he needs to know how revenue is trending, who owes the company money and which bills are due. He would rather type ordinary questions than learn report menus. His company's ledger is in Rillet, and the Rillet plugin in the Claude marketplace addresses this. According to its listing, connecting Claude to the Rillet general ledger lets users do four things in plain English: query financials, analyze revenue and SaaS (software as a service) metrics, manage AR/AP, and create journal entries. AR/AP means accounts receivable and accounts payable, the money owed to and by the business. His revenue question falls under the second item, and his questions about customers and bills fall under the third.